**`view` on Create a Memory (Amazon Bedrock, beta)**

The `view` query parameter defaults to `basic` on create operations, and this shapes the response of the Claude API's beta Create a Memory endpoint on Amazon Bedrock. The endpoint creates a memory, a text document inside a memory store, and returns it. Under `basic`, the returned object has `content` set to `null`. To have the text included in the response, set `view=full` on the request:

```
POST /anthropic/v1/memory_stores/{memory_store_id}/memories?view=full
```